**Are auto-generated descriptions good enough for tool search?**

*Ours come straight from endpoint metadata, like "POST handler for OOO resource." I planned to write them once and forget them. Claude API.*

Rewrite them, and plan to revisit them. With the tool search tool, Claude finds deferred tools by searching names, descriptions, argument names and argument descriptions, so the wording affects whether a tool gets discovered. Descriptions should be clear and contain the keywords that users choose when describing their tasks:

```json
{
  "name": "hr_request_time_off",
  "description": "Request vacation, time off or out-of-office days",
  "input_schema": { "type": "object" },
  "defer_loading": true
}
```

After launch, monitor which tools Claude discovers. The `tool_references` array in each search result names them. When an expected tool fails to show up, refine its description with the words users actually typed.